Numbers and dates bound into a Redshift Data API query are sent as strings, such as `"42"`, and Redshift casts each one to the type of the column. A null has no bound form at all and must be written as a literal `NULL` in the SQL text. Placeholders take a colon and a case-sensitive name matching `[0-9a-zA-Z_]+`. Anthropic's claude-tag-plugins redshift-api reference calls each name and value pair a SqlParameter, supplied in the `Parameters` array:

```json
"Sql": "SELECT * FROM t WHERE id = :id",
"Parameters": [{"name": "id", "value": "42"}]
```